Who owns what in a team, a decision one channel made once, and the output format a channel prefers are all facts that apply locally. Writing them into a Claude Tag skill would carry them to every channel under the scope, since that's how far skills in the skills repository reach. Keep the repository for instructions any team would reuse, and put these channel-level details in Claude Tag's channel memory.